# MCP connection status in the Claude Agent SDK

An agent built with the Claude Agent SDK reaches external tools through MCP (Model Context Protocol) servers, and any of those servers can fail to connect. The server process might not be installed, its credentials might be invalid, or a remote server might be unreachable.

Such a failure produces no exception. `query()` does not throw in TypeScript or raise in Python when an MCP server cannot connect, so a try/catch or try/except block never sees it. The information arrives as data: at the start of each query, Claude Code emits a `system` message with subtype `init` that lists every MCP server and its connection status. The `status` field holds one of five values: `"pending"`, `"connected"`, `"failed"`, `"needs-auth"` or `"disabled"`.

Of these, `"pending"` is the most easily misread, because on its own it is not a failure. In the init message it covers three situations:

- The server has not connected yet.
- The server's tool list was served from the cache.
- The connection deadline expired. A server in this position reports `"pending"` or `"failed"`, depending on timing.

A server that is still `"pending"` at init therefore needs another check later. The TypeScript SDK provides `mcpServerStatus()` for this, and the Python SDK provides `ClaudeSDKClient.get_mcp_status()`.

Status is also not fixed once a server is up. A remote server that reported `"connected"` is moved back to `"pending"` while Claude Code reconnects to it. Either status call can then return `"pending"` for a server that was connected earlier, although the application changed nothing in its configuration.